**Q: Quickest way to launch the ACME retail demo from anthropics/commerce-agents? And which ports?**

Use `scripts/run_demo.py` with the `retail` vertical. It has three forms:

```bash
python scripts/run_demo.py retail               # API :8000 + storefront :3000
python scripts/run_demo.py retail --merchant     # API :8000 + portal :3100
python scripts/run_demo.py retail --all          # both web apps over one API
```

With no flag you get the API on port 8000 and the shopper storefront on port 3000. Adding `--merchant` brings up the API on 8000 with the merchant portal on port 3100 instead. To have the storefront and the portal running together, pass `--all`, which serves both web apps over a single API.